**Q: Where's the definitive list of which Claude Enterprise features fall under the HIPAA BAA?**

Look in the Implementation Guide for HIPAA Entities, hosted on the Anthropic Trust Center. It is the authoritative reference for the HIPAA status of every Claude Enterprise feature, meaning whether the feature is covered by your Business Associate Agreement (BAA), available but not covered, or disabled. The guide also contains the detailed implementation requirements and technical specifications. You can download it directly during the HIPAA setup flow. To view the guide you need to request access, and requests that come from a domain matching an existing customer account are approved automatically.